While building a typed HTTP client for her startup's backend, Shauna Moore has to decide which request headers her model-lookup function should expose and which of them her code must insist on. She had been copying headers from other calls without knowing which applied.

The call she is wrapping is the Claude API's beta Get a Model endpoint, `GET /v1/models/{model_id}`. Its reference lists three headers, and all three are optional:

- `anthropic-version`, a string
- `anthropic-beta`, an array of `AnthropicBeta` values
- `anthropic-workspace-id`, a string

Shauna can therefore type two of them as optional strings and the beta header as an optional array. In Anthropic's curl example for the endpoint, the version header is sent as `anthropic-version: 2026-10-21`, and the Claude Platform on AWS example also sends `anthropic-workspace-id`.